`recruiting-pipeline` is a skill in the human-resources (HR) plugin, which Anthropic publishes in its GitHub repository anthropics/knowledge-work-plugins. Its file is `human-resources/skills/recruiting-pipeline/SKILL.md`. The skill instructs Claude to help track and manage a recruiting pipeline across its full span, beginning at sourcing and ending at offer acceptance. In the HR plugin, skills are domain knowledge meant to be used automatically when relevant, unlike the plugin's commands, which a user invokes explicitly with a slash.